`ImageBlockParam::from_bytes` creates an image block from raw bytes and a media type in the Anthropic Rust SDK (beta). For a PNG stored locally, `tokio::fs::read` supplies the bytes and `Base64ImageSourceMediaType::Png` states the format. The block is followed by `.into()` and placed in the array that `MessageParam::user` receives:

```rust
let chart = tokio::fs::read("chart.png").await?;
let question = MessageParam::user([
    ImageBlockParam::from_bytes(chart, Base64ImageSourceMediaType::Png).into(),
    ContentBlockParam::text("What trend does this chart show?"),
]);
```

The resulting `question` is a user message ready for a Claude API request.